**`nextPage()` and `nextPageParams()` in the Anthropic Java SDK**

`nextPage()` and `nextPageParams()` are the pagination methods that replaced `getNextPage` and `getNextPageParams` in Anthropic Java SDK 2.0.0, released 2025-05-22. Both return non-optional types. Since neither can hand back an empty optional, they throw when it is impossible to get another page, so `hasNextPage()` has to be called before either one.

```java
if (page.hasNextPage()) {
    var next = page.nextPage();
}
```